**Perceived latency in commerce agents**

Perceived latency is the time a user feels passing until the screen does something. Anthropic's "A guide to the anatomy of effective commerce agents" (Ali Shazal and Matthew Koen, September 2, 2026) treats it separately from total task time and describes two techniques that shorten it without touching the model.

The first applies to presentation tools, which are tools the model calls to produce a UI component such as a product carousel or an itinerary. A rendered commerce response is typically 500–700 output tokens. Without streaming, that amounts to five or more seconds of a spinner. The guide's remedy is to send each parameter of the presentation tool to the client as it streams and to render the page progressively.

The second, which the authors call "show the work," covers the stretch in which the agent is still gathering context. For each step the interface displays a short progress line in plain language, for example "finding hotels near the water". The line can be built from arguments the tool already has, such as the query of a product search, or the team can add a `user_facing_message` parameter that prompts the model to write it.

Both are changes to the harness, the code that runs the agent. In the guide's side-by-side comparison, the agent, tools and prompt were identical and total time was about the same, but the moment at which the user first saw something was quite different.

Prompt caching, the reuse of an already processed request prefix, affects speed as well. In the authors' experience, cached token reads are around 1.5 to 2x faster at ~100k tokens, with relatively linear scaling as token counts grow. The best commerce deployments they had seen ran at 90–99% cache hit rates.